A request header with the value `mcp-tunnels-2026-06-22` signals that the call is aimed at tunnels in the Claude API. Written in full, it looks like this:

```
anthropic-beta: mcp-tunnels-2026-06-22
```

The feature that requires this header is the Tunnels API. Its status is research preview, and Anthropic may alter it with no deprecation period. A developer who calls `GET /v1/tunnels/{tunnel_id}/certificates/{certificate_id}`, for example, has to include the header and should expect that the interface can change.